**Q: A user says her Claude Enterprise group should be giving her more access than it does. How can I check programmatically which custom roles that group carries?**

Read the group through the Admin API. Either of these shows groups and the custom roles attached to them:

```
GET /v1/organizations/rbac_groups
GET /v1/organizations/rbac_groups/{rbac_group_id}
```

The first covers your enterprise's groups, and the second targets a single one. Use an Enterprise Admin API key with `read:rbac_groups`, or with the read-only `read:org_audit` scope.

If a role turns out to be missing, the fix happens outside the API. Attachments between custom roles and groups can be read by the Admin API but not changed by it. They're managed in claude.ai organization settings at https://claude.ai/admin-settings.